Someone who wants to check a configured spending cap from the terminal needs two values: the ID of the spend limit and an API key. The ID goes at the end of the URL, and the key is sent as a Bearer token in the `Authorization` header:

```bash
curl https://api.anthropic.com/v1/organizations/spend_limits/$SPEND_LIMIT_ID \
    -H 'anthropic-version: 2026-10-21' \
    -H "Authorization: Bearer $ANTHROPIC_API_KEY"
```

This command calls Get Spend Limit, a beta organization endpoint of the Claude API.